Model switching in Claude Code was improved in version 2.1.301 for one specific case, a move to a model with a smaller context window. If the conversation is too long for the new model, it is summarized before the new model takes over. The summary is written by the previous model, the one that was in use before the switch.